# Review: a help desk runbook for Claude Code updates

A teammate submitted this draft for the team wiki:

```text
1. Run `claude update`.
2. It worked if you see "Claude Code successfully installed!".
3. On "Release verification failed", rerun right away.
4. On "Download timed out", rerun on the same network.
5. On a proxy network, nothing extra is needed.
```

**Step 2 checks the wrong string.** `Claude Code successfully installed!` is what `claude install` prints on success. A successful `claude update` prints a line that ends with `to version <new version>`.

**Step 3 ignores the reason.** The message `Release verification failed for Claude Code` includes a value in parentheses, and that value decides the response. Rerunning the same command from the shell is right when the value starts with `sidecar_fetch_`. For every other value, the user should try the same command again later. Add an exit too: with any value, a repeated message should be reported with its full text.

**Step 4 misses the remedy.** `Download timed out: exceeded the total deadline` appears when the binary download by `claude install` or `claude update` stays connected but isn't done within 10 minutes. The retry of `claude update` should happen on a faster or less throttled network.

**Step 5 is incorrect.** Where the network requires a proxy, `HTTPS_PROXY` must be set before running the installer or `claude update`. The runbook also needs a line for the case where a corporate proxy keeps closing the transfer, whether the download drops or times out: ask the network team to allow the full download from `downloads.claude.ai`.